If Anthropic's review of your connectors for **Continue with Claude** (beta) can't be requested, check the workspace: only your organization's default workspace in the Claude Console works. Certain changes and data settings can also block a request or cancel it. A single request holds at most 10 connectors, each with a server that uses the OAuth app's client ID. The Console might offer to include connectors in the app's own review. Otherwise, go to **Connectors** on the app's **Settings** tab and click **Submit for review** to open **Submit connectors for review**.